**Q: What does an MCP server actually send back when a client asks for one of its prompts? A plain string?**

It sends back a list of messages. In MCP (Model Context Protocol), a prompt defines a set of user and assistant messages, and the server returns those messages when a client requests the prompt. The client can use them directly: the list is ready to be sent straight to Claude. In a Python server built with FastMCP, you can see this in the prompt function's return type, `list[base.Message]`, where `base` is the message-types module imported with `from mcp.server.fastmcp.prompts import base`. Even a prompt consisting of a single user message is returned inside a list.